Before signing with a facilities provider, a hotel group's operations director asks counsel a simple question: how long are we committed, and how do we get out?

Counsel can use /review-contract, a skill in the legal plugin of Anthropic's knowledge-work-plugins repository, which gives Claude a list for term and termination clauses. It begins with the initial term, renewal terms, auto-renewal provisions and notice periods. For termination for convenience, Claude checks whether it is available, the notice period, and any early termination fees. For termination for cause, Claude checks the cure period and what constitutes cause. The review then turns to the effects of termination, namely data return, transition assistance and survival clauses, and to the wind-down period and obligations. Because the skill does not provide legal advice, counsel should verify the analysis before answering the director.